**Does the Legacy ZDR exception extend to HIPAA?**

*I read that one kind of Managed Agents deployment can qualify for zero data retention, and I took that to mean the same deployment clears HIPAA as well. Right?*

No, the two statuses are separate. Claude Managed Agents (beta) is not eligible for zero data retention (ZDR), with exactly one exception: self-hosted Managed Agents under Legacy ZDR. Both conditions are part of it, self-hosted and Legacy ZDR.

HIPAA has no counterpart to that exception. The listed status is "not eligible," and it applies to all Managed Agents sub-features, webhooks among them. Qualifying for the ZDR exception therefore tells you nothing new about HIPAA.